Grace's gardening calendar has an enlarge button that lingers after the calendar is already enlarged, and its columns overflow in tight spaces. She wants the button only where it is useful and a denser layout when space is short.

An MCP App view, one rendered instance of the app's UI in Claude, can read both answers from `app.getHostContext()`. In this TypeScript, `app` is her `App` instance and `expandButton` is her `<button id="expand">`:

```ts
function layOut() {
  const context = app.getHostContext();
  const size = context?.containerDimensions;
  const canExpand = context?.availableDisplayModes?.includes("fullscreen") ?? false;
  expandButton.hidden = !canExpand || context?.displayMode === "fullscreen";
  document.body.classList.toggle("compact", !!size && "width" in size && size.width < 600);
}

app.addEventListener("hostcontextchanged", layOut);
await app.connect();
layOut();
```

The button hides when Claude doesn't offer `fullscreen` or the view is already in that mode, and the compact class applies below 600 pixels. The function runs after connecting and on each `hostcontextchanged` event. The `app.addEventListener` call requires `@modelcontextprotocol/ext-apps` 1.4.0 or later.